Marisol runs platform operations for a logistics company, and a nightly job keeps failing in one of her team's workspaces. She suspects that the job's non-human identity was never added there, and she wants to check that one identity against that one workspace.

The Claude API has an endpoint for this, Get Service Account Workspace Member. It retrieves a service account's membership in a workspace:

```
GET /v1/organizations/workspaces/{workspace_id}/service_accounts/{service_account_id}
```

Marisol fills in the workspace ID and the service account ID, and the response is the membership record for that pair. The credential matters: the request needs an OAuth access token that carries the `org:admin` scope. If she tries the call with an Admin API key, it won't work, because this endpoint does not accept Admin API keys.